**Planning a rollback path here. If we upgrade to Claude Mythos 5.2 and have to revert to Claude Mythos 5.1 with sessions still open, will those sessions start throwing errors?**

Unreadable thinking blocks alone won't cause errors. Claude Mythos 5.1 can't read the `thinking` blocks that hold Claude Mythos 5.2's reasoning, so the Claude API drops them and the request succeeds. What you lose on rollback is that reasoning: `claude-mythos-5-1` continues the conversation without it.

The upgrade direction works differently. Claude Mythos 5.2 does read Claude Mythos 5.1's thinking blocks, so a session that moves from `claude-mythos-5-1` onto `claude-mythos-5-2` keeps what it reasoned earlier. Compatibility runs one way, from the older model's blocks to the newer model.